`execution_identity`, in the `anthropic_beta_bedrock_agent` data source of the Anthropic Terraform provider, holds the IAM role that a session of a Managed Agents agent on Amazon Bedrock can take when its create-session request names no role. The attribute is null in only one case: an agent that was stored with no role. No request can create such an agent.

```hcl
data "anthropic_beta_bedrock_agent" "example" {
  agent_id = "<agent ID>"
}

output "identity" {
  value = data.anthropic_beta_bedrock_agent.example.execution_identity
}
```